Ola maintains a sailing club's chat assistant, built with Python and the Claude API. When its weather lookup receives bad input, it raises an error that says only "failed." Ola figured the wording was unimportant, since club members never read it.

Claude does read it. The weather lookup is a tool function, a Python function that runs when Claude decides it needs extra information, and Claude can see the error messages such a function raises. It might then retry the call with corrected parameters, so the message should be meaningful. If Ola's function raises "Location cannot be empty" when the location is blank, Claude might try calling it again with a proper location value. The retry is a possibility and not a guarantee, but a message naming the faulty parameter tells Claude what to correct.